`TryFrom`, `From` and `from_raw` have distinct jobs in the conversion rules of the Anthropic SDK for Rust. `TryFrom` checks the value. `from_raw` is the visible way not to check. `From` cannot fail, and it loses nothing unless its docs list what it drops. The rules, found in the `CLAUDE.md` of anthropic-sdk-rust, also say that a stable request type and its beta copy have no public conversion.